To approve an ad budget change knowingly, an owner needs to see what is changing, what it costs now, what it will cost, and whether it can be undone. One format covers this with five fields: Change, Costs today (monthly and daily), After (monthly and daily), Net (the savings and the expected effect on leads) and Reversible, followed by "Proceed?". It is the "good" example, filled in with sample dollar amounts, in the gotchas file of the ad-manager skill in Anthropic's Small Business plugin.